An open-source maintainer, Gabriel, wants to audit every service in a repository for unhandled promise rejections. He sets three rules: helpers may not create further helpers, at most five may run together, and the run stops near five dollars.

The Claude Agent SDK enforces all three for subagents, the separate agent instances Claude spawns. Depth and concurrency are environment variables passed through `env`, and spend is a query option. In Python:

```python
env={
    "CLAUDE_CODE_MAX_SUBAGENT_SPAWN_DEPTH": "1",
    "CLAUDE_CODE_MAX_CONCURRENT_SUBAGENTS": "5",
},
max_budget_usd=5.0,
```

In TypeScript, where `env` replaces the subprocess environment:

```typescript
env: {
  ...process.env,
  CLAUDE_CODE_MAX_SUBAGENT_SPAWN_DEPTH: "1",
  CLAUDE_CODE_MAX_CONCURRENT_SUBAGENTS: "5",
},
maxBudgetUsd: 5,
```

The query stops once estimated spend reaches $5, and the final cost can be at or above that amount. Gabriel needs Python SDK v0.2.127 or TypeScript SDK v0.3.219 or later, because some limits are missing or default differently on earlier releases.